Carlos built a Claude Code plugin for his marketing agency, a directory holding skills, an agent, hooks, and an MCP server. The account managers never open a terminal; they work in claude.ai chat and Cowork. He wonders whether he has to rebuild everything in another packaging format for them.

He doesn't need a new format. The plugin format Claude Code uses also installs on claude.ai and in Cowork. The catch is that those surfaces load a different set of plugin components, so he can't assume that every part working in his Claude Code sessions will be active for his colleagues.

Before promising anything, Carlos should read "Plugins on claude.ai and in Cowork" on claude.com and compare its component support table against what his plugin contains.